Olga, an analyst, keeps hand-edited spreadsheets and scripts in the folder where she runs Claude Code. She is about to switch on the setting that stops most approval prompts, and she assumes that sandboxed commands can't hurt anything.

That setting is auto-allow, a sandbox mode of Bash sandboxing in which Claude Code approves most sandboxed Bash commands for you. It carries two risks. Bash commands can change or delete files with no prompt in any folder that sandboxed commands can write to. And a script that a command writes there can later run outside the sandbox: Claude can ask to rerun it unsandboxed, or Olga might run it herself.

If she wants to keep reviewing commands, she can pick **Sandbox commands, with regular permissions** in `/sandbox`, which applies the same limits.